A security team lead, Renée, is sketching a bug-hunting pipeline. She wants the tool to work out what could be attacked first, then pass results between steps in a predictable format.

The Vulnerability Detection Agent, recipe 06 of the Claude Agent SDK cookbook in anthropics/claude-cookbooks, has that structure. Threat modeling happens in a `ClaudeSDKClient` session, the SDK's stateful interface. The session follows a bootstrap-then-interview pattern and writes the file `THREAT_MODEL.md`.

The remaining work runs as chained stages. Find, triage and report are separate calls to `query()`, the stateless interface, and they emit schema-conformant JSON. Renée therefore gets a Markdown threat model from the session and JSON from the chained calls. The recipe targets C code and memory-safety bugs, and she can trace each stage in `06_The_vulnerability_detection_agent.ipynb` and `vulnerability_detection_agent/`.